**An invitation was declined without a prompt**

Marco, a recruiter, switched Claude to "Automatically approve" mode to get through a backlog. Later he saw that Claude had declined a meeting invitation without checking with him, and he wants the final say on such steps.

The mode explains it. With the Microsoft 365 connector, actions that normally need confirmation can run unprompted in "Automatically approve" mode. These actions are sending or forwarding email, sending Teams messages, creating, changing, deleting, or responding to calendar events, and setting an automatic reply. Claude still asks if an automated check flags the action as risky or if the user's organization requires approval, but the check can miss risky actions.

To approve these actions himself, Marco can use Manual, or he can set the tool's permission to "Always ask" if that option is available to him.